Hana looks after systems for a bicycle wholesaler. Its inventory tool server has no login screen and expects only an API key in a request header. She wants Claude to use it.

Claude Tag's **Fixed headers** option for a custom MCP server covers this case. Claude sends the key or token in a request header, and nobody signs in. After choosing the server with the **MCP Connector** credential type, Hana selects **Fixed headers**, enters the header using a key or token from an account made for Claude, and clicks **Connect**.

The screen can look different. If Claude detects that the server needs no sign-in, the tab is called **No sign-in**, and the header goes under **Additional headers (optional)**.

If the key or token later expires, Hana has to replace the value herself.